A matching `rule_id` identifies the earlier Activity Feed event to use as a baseline for a Claude Tag domain entry. Rule events (`ccr_agent_proxy_rule_created` and `ccr_agent_proxy_rule_updated`) show the entry after a change, so the change itself is found by comparing the new event's fields, such as `hosts`, `ports` and `action`, with those of the previous event that has the same `rule_id`. The comparison won't show edits to the text of a path pattern or path prefix. The Claude Tag API is a beta available to Claude Enterprise organizations only.